**Trimming what a tool sends back**

Kwame, an office systems engineer, passes his company's room list straight through to Claude. Every search result carries each room's floor and cost center, although staff only ask which room is free and large enough. He left the extras in because forwarding the whole API response was the quickest thing to write.

On an MCP server, everything a tool returns goes into Claude's context, the material Claude works from. Fields that Claude doesn't need only take up space there. Kwame's `find_available_rooms` tool should call `GET /rooms`, drop the floor and cost center, and return just what the task requires. For a request for six people at 10 a.m., the result looks like this:

```json
{"available_rooms": [{"id": 3, "name": "Room 215", "seats": 12}]}
```

The `id` stays because the separate `book_room` tool takes it as input.